**Worked example: from XVCL files to tested VCL**

Suppose a developer keeps a Fastly project in XVCL files and has installed the XVCL and Falco skills from the Fastly Agent Toolkit, Fastly's plugin for coding agents. One of the prompts that Fastly suggests for the toolkit fits the situation:

```
Transpile my XVCL files to VCL and test them with Falco
```

The request has two halves, and each corresponds to one skill.

*Transpiling.* XVCL is a VCL transpiler, so it turns XVCL files into VCL. It has metaprogramming features such as loops, constants and macros.

*Testing.* Falco is the tool named for the second half. Testing is one of four things that it does with VCL, the other three being linting, simulation and formatting. A developer who wants linting as well can follow up with another of Fastly's suggested prompts, "Lint my VCL files and fix any errors".

What the skills contribute at both stages is curated reference documentation, which every skill in the toolkit provides and which the agent consults when working on Fastly projects. According to Fastly, this helps the agent avoid common pitfalls. Its examples are VCL scope violations, deprecated syntax, incorrect placement of the Vary header, and missing `local_server` configuration.